The `tool_configuration` key identifies a request body written for `mcp-client-2025-04-04`, a deprecated version of Claude's MCP connector. The connector is the beta Messages API feature for reaching remote Model Context Protocol (MCP) servers. In that version, the key sat inside a server's entry:

```json
{
  "mcp_servers": [
    {
      "type": "url",
      "url": "https://example-server.modelcontextprotocol.io/sse",
      "name": "example-mcp",
      "authorization_token": "YOUR_TOKEN",
      "tool_configuration": {
        "enabled": true,
        "allowed_tools": ["example_tool_1", "example_tool_2"]
      }
    }
  ]
}
```

Requests shaped like this should migrate to `mcp-client-2025-11-20`. There, tool settings leave the server entry and go into an MCPToolset, an object of type `mcp_toolset` in the `tools` array.